**Floor plan scan is blurry. What happens at setup?**

If the plan cannot be read reliably, the daily-production-report skill in Claude for Manufacturing tells Claude to stop the floor-view setup turn and ask for a clearer plan or a larger export. The floor view is the schematic that puts machine figures on the plant's layout. The trigger is a `read_confidence` of `poor`, set when more than a quarter of the machines have labels marked `unsure` (small, rotated, overlapped, cut off or low-contrast), or when the text cannot be read at normal size. The skill tells Claude never to guess labels. The quarter is a starting cutoff, not a value set by the plant.